Two Claude Code messages can trace back to one variable. `Nothing started. Claude Code's built-in /ship is turned off while` names the variable to unset. `/ship is turned off right now` has, as one cause, a variable set once the session was already running, for example under `env` in a settings file. Both messages also exist for `/steward`. The variable to look for, in your shell and in your settings files, is `CLAUDE_CODE_DISABLE_SHIP` (v2.1.331 or later). Clear it and restart `claude` to use these pull request commands again.